Mei is adding a study-planning agent to her language-tutoring app. It should always follow her teaching handbook, remember each learner separately, and stay useful after months of accumulated notes.

Anthropic's launch-your-agent skill gives a different Claude Managed Agents answer to each need. The handbook is reference material that the agent should always consult and never change, so it goes into a second memory store set to `read_only`. The skill calls this "cheap insurance against prompt-injection poisoning".

Per-learner memory follows the per-customer pattern: one memory store for each end user or customer, attached per session. It pairs with a vault per user, a vault being where credentials are kept.

For memory that gets messy over time, the skill builds nothing yet. It adds a roadmap note for Dreams consolidation, which is a research preview.